**We use Claude Platform on AWS. I've heard we can still get Access Transparency and that it goes through our Anthropic rep. Is that right?**

That's right, provided your organization is eligible. Anthropic makes Access Transparency available to eligible customers on two platforms: the Claude API and Claude Platform on AWS. The feature records an event when Anthropic personnel read your retained Claude Messages API or Claude Code content. To get it, talk to your Anthropic account representative, who can set up a request for you. Being on Claude Platform on AWS puts you on a supported platform, but Anthropic's wording still restricts availability to eligible customers.